**Mantle model IDs in Claude Code's `availableModels`**

Entries in `availableModels` that start with `anthropic.` are added to Claude Code's `/model` picker as custom options. With the Amazon Bedrock Mantle endpoint enabled, Claude Code routes the entries that match the Mantle format to that endpoint. The setting still restricts the picker to listed entries. A Mantle ID embeds a family name, so it counts as a specific entry and disables that family's wildcard. Alongside any Mantle IDs, list the version prefixes or full IDs that should remain selectable.